Two administrators at a software studio disagree about when a workspace's data retention override was switched, and in which direction. Chat history doesn't settle it.

The Claude Compliance API keeps a separate activity type for each direction. `platform_workspace_inference_data_retention_enabled` means the zero data retention override was enabled for a workspace, and `platform_workspace_inference_data_retention_disabled` means it was disabled. One request can return both:

```
GET /v1/compliance/activities?activity_types[]=platform_workspace_inference_data_retention_enabled&activity_types[]=platform_workspace_inference_data_retention_disabled
```

Both activity types carry `workspace_id`, so the pair can pick out the disputed workspace. Both also have an optional boolean `previous_value`. On the disabled activity, it holds the override's state immediately before the change. It can be null or missing, so they shouldn't count on it in every record. The `actor` and optional `created_at` fields supply the who and when.